**Writing a prompt of several lines in Claude Code**

A multi-line code block or log can simply be pasted into the Claude Code prompt as it is. For a line break while typing, two methods are independent of the terminal in use: type a backslash (`\`) and then press `Enter`, or press `Ctrl+J`, which needs no setup. Mac users have a further choice that does depend on setup: once the terminal has Option enabled as Meta, `Option+Enter` adds the new line.